A conference producer spends her mornings switching between screens to deal with the people coming to her event, the talks on the program, the companies on the show floor and the appointments booked between them. She already works with Claude and wonders whether she could handle those four areas from there.

If her event runs on RainFocus, she can. The RainFocus connector, listed in the Claude marketplace on claude.com, lets users manage attendees, sessions, exhibitors, and meetings for their RainFocus-powered events from Claude. It works by giving Claude access to her RainFocus event data. The listing page has an "Add to Claude" button, and use of the connector requires a RainFocus account with Integration Suite access and a configured MCP Profile, which is RainFocus's OAuth-secured connectivity layer for AI agents.